# How to Lay Out and Serve Skill Files over MCP

These steps apply to a server that implements the MCP Skills extension (`io.modelcontextprotocol/skills`) under protocol revision `2026-07-28` or later. A skill is a directory with a `SKILL.md` file and optional supporting files, and its manifest lists each file's URI, SHA-256 digest and byte size.

**1. Start `SKILL.md` with YAML frontmatter.** The file MUST begin with frontmatter that contains `name` and `description`.

```markdown
---
name: code-review
description: Review code using the team's checklist.
---

# Code review

Read `references/checklist.md`, then review the diff.
```

**2. Match the directory to the name.** The final segment of the parent directory's path MUST equal `name`, so this file fits `skill://code-review/SKILL.md`.

**3. Write relative references from the skill's root.** Clients resolve them against the root directory, which turns `references/checklist.md` into `skill://code-review/references/checklist.md`. Clients fetch that file from the same server, because every skill read goes to the originating server.

**4. Serve each file through `resources/read`.** The client puts the file's URI in `params.uri`, for both instructions and supporting files. The result holds a `contents` array whose items carry `uri`, `mimeType` (such as `text/markdown`) and `text`, together with `resultType: "complete"`, `ttlMs` and `cacheScope`.

**5. Expect the host to check the bytes.** When the model asks for a supporting file while a skill with a manifest is active, the host resolves the URI within the manifest it retained at load time and sends `resources/read`. It verifies the byte size and digest, and only afterwards hands the content to the model, together with its server origin.